An accounts payable assistant has three slow custom tools: one recalculates an internal forecast, one fetches messages from suppliers, and one pays invoices. The developer wants Claude to keep working while they run, and asks where a safety review should concentrate.

Async tools on the Claude Messages API supply the behavior: the application answers a call with a `tool_result` block marked `status: "running"` and sends the outcome later. Anthropic advises learning how to handle async tool output safely before building. That matters most when a tool takes a risky step, such as a deploy or a payment, and the guidance also targets tools that return text from outside the developer's control.

Here the invoice tool makes payments and the supplier tool returns text written by others, so those two need the closest attention.